Late in an on-call shift, a backend engineer named Jonas gets paged about the screen-sharing help feature on an event-ticketing site. Most of the alerts say 2001 and one says 9999. Neither number looks like the 10xx codes he has seen before.

Both belong to categories of their own in the Zoom Cobrowse SDK. According to the zoom-cobrowse-sdk skill, part of the partner-built Zoom plugin in the anthropics/knowledge-work-plugins GitHub repository, error 2001 is `TOKEN_INVALID`, the only code it lists under auth errors. Error 9999 is `UNDEFINED`, the only code it lists under service errors.

So the 2001 alerts name an invalid token, while 9999 carries a name that identifies no particular cause. Jonas opens the skill's `troubleshooting/error-codes.md`, which has an entry for each code, and keeps its JWT authentication guide on token generation nearby for 2001.